Measuring the cost and tokens of the classifier requests that Claude Code sends itself in auto mode is possible through OpenTelemetry metrics, though the figure isn't exclusive: other auxiliary use of the classifier's model is mixed in. It works on v2.1.326 or later for credentials like an API key, cloud account, or Enterprise `/login` sign-in. Group the cost or token metric by `model`, and keep only data whose `query_source` attribute is `"auxiliary"`.